**Can I make a Claude Haiku app smarter without replacing Haiku?**

*I'm fairly new to this. My app uses Haiku and I'd like better results, but moving everything to a larger model looks expensive. Is there anything in between?*

There is a middle option: the advisor tool, a beta feature of the Claude API. You keep Haiku as the executor, meaning the model that does the task, and add an Opus or Fable model as the advisor, which Haiku can consult mid-generation for strategic guidance. That gives a step up in intelligence. On price, expect to pay more than for Haiku alone, but less than you would by switching the executor to a larger model. The gain is task-dependent, so test it with your app's real requests.